An author starting a Model Context Protocol proposal, called a SEP, opens the markdown file with the heading `# SEP-{NUMBER}: {Title}`. Below it come six fields: Status, Type, Created, Author(s), Sponsor and PR. The creation date is written as YYYY-MM-DD, and an author appears as `Name <email> (@github-username)`. This required header comes from SEP-1850, the PR-Based SEP Workflow process proposal dated 2025-11-20. Because that proposal is Final and preserved as accepted, the current MCP specification and its changelog are the authority on anything that changed later.